Claude's permissions in a connected tool match those of the user. A connector links Claude to an app such as a calendar, email, or CRM, and in each of those apps Claude works through the user's own account. As a result, Claude has the same access the user has. Whether it asks before an action like changing a record is a separate matter, decided by the user's permission setting.